The Commercial Terms of Service is one example of the agreement with Anthropic under which signing in with Claude is provided, together with the Service Specific Terms. The feature is a Beta Service, which means prerelease software. During the beta, its endpoints, parameters, and behavior can change, and it might not be suitable for production use.